Skills, agents, and hooks that a project already keeps under `.claude/` don't need to be written again to become shareable as a single unit. They can be moved as they are into a Claude Code plugin. Where you stand in the terminal matters during this conversion: a command like `cp -r .claude/agents my-plugin/` uses relative paths, so it has to run in the directory that holds `.claude/`, which is the project root. The plugin starts out there, and you're free to relocate it afterwards.